**Provisioned-throughput ARN in `models:`**

A provisioned-throughput ARN, mapped in `models:` to the name of the first upstream, makes the Claude apps gateway use your Amazon Bedrock provisioned capacity first. The remaining upstreams keep the on-demand ID, so provisioned capacity is exhausted before failover.

```yaml
models:
  - id: claude-opus-4-8
    label: Claude Opus 4.8
    upstream_model:
      bedrock-pt: arn:aws:bedrock:us-east-1:111111111111:provisioned-model/abcdef
      bedrock-od: us.anthropic.claude-opus-4-8
      bedrock-acct2: us.anthropic.claude-opus-4-8
      anthropic-fallback: claude-opus-4-8
```

List the upstreams in that same order under `upstreams`: provisioned, on-demand in another region, a second account, then the direct Anthropic API. Falling back to the Anthropic API changes which agreement, geography, and other terms govern the request.